Field engineers at a solar installer often start a Claude session first and file it under the customer's project days later. The developer of the job-costing tool needs to know whether the early, unfiled work lands on the customer's line.

The answer depends on the date of the usage. In reports by project from the beta usage and cost analytics API (header `analytics-usage-cost-2026-08-24`), usage that had no project when it occurred stays in the rows with no project. The exception is usage from before December 15, 2026 (UTC). That older usage can be listed under the project that its session had when the data was last calculated, provided the project's ID starts with `claude_proj_`. With any other ID, such as an upgraded project's `chan_` ID, it's in the rows with no project.

For usage from December 15, 2026 (UTC) onward, the tool can't count on late filing to attribute earlier work.